A developer working on a school timetable planner has two identifiers pasted into a scratch file with no labels. Her script asks for the one that names the running conversation, and she can't remember which is which.

In Claude Managed Agents (beta), the prefix tells them apart. An agent's ID starts with `agent_`; it is what `agent.id` holds after `client.beta.agents.create` in the Python SDK. A session is created for an agent, and its ID starts with `sesn_`. Sending and streaming events both take the session's ID, so the `sesn_` value is the one for her script:

```python
from anthropic import Anthropic

client = Anthropic()
session_id = "sesn_..."

with client.beta.sessions.events.stream(session_id) as stream:
    client.beta.sessions.events.send(
        session_id,
        events=[{"type": "user.message", "content": [{"type": "text", "text": "Plan Monday."}]}],
    )
```